# Observability in Claude Code 2.1.121 to 2.1.126

Claude Code, Anthropic's agentic coding tool for the terminal, emits OpenTelemetry data in the form of log events and spans. Three close releases changed what that data contains.

Version 2.1.121 added three fields to LLM request spans: `stop_reason`, `gen_ai.response.finish_reasons` and `user_system_prompt`. The last of these is gated behind `OTEL_LOG_USER_PROMPTS`.

Log events changed in 2.1.122. Numeric attributes on `api_request` and `api_error` events, which had been sent as strings, are now emitted as numbers. A new event, `claude_code.at_mention`, records the resolution of `@`-mentions.

With 2.1.126, the `claude_code.skill_activated` event began firing for slash commands that a user types. It also gained an attribute, `invocation_trigger`, which holds one of three values: `"user-slash"`, `"claude-proactive"` or `"nested-skill"`.

Related changes affect teams that run Claude Code through a cloud provider. Host-managed deployments, marked by `CLAUDE_CODE_PROVIDER_MANAGED_BY_HOST`, used to disable analytics automatically on Bedrock, Vertex and Foundry, and 2.1.126 ended that. For Bedrock, 2.1.122 introduced `ANTHROPIC_BEDROCK_SERVICE_TIER`, an environment variable that picks the `default`, `flex` or `priority` service tier. Claude Code passes the choice on in the `X-Amzn-Bedrock-Service-Tier` header.

One signal is meant for the person at the keyboard rather than for a telemetry pipeline. In auto mode, a stalled permission check once looked as if the tool were running. Since 2.1.126 the spinner turns red in that case.